**How much weight can I put on the small percentages in Anthropic's cache-duration comparisons for Claude Sonnet 5.5?**

Little, when the gap is only a few percent. Each cell in the comparison of prompt cache settings holds three sessions, and the figures for 6-minute pauses hold two. One result shows the size of the noise. Keep-alive means sending extra requests to refresh the 5-minute cache during pauses; with no pauses it sends none, so it is equivalent to the plain 5-minute setting. Even so, those two configurations differed by as much as 23% within a single run. A few-percent difference in a three-run average is therefore not a clear effect.